The communications officer of a food bank has finished the annual report as a PDF and wants it turned into a digital flipbook. The file sits on his laptop, and he asks how to get it into the charity's Flipsnack account through Claude.

The Flipsnack connector for Claude creates a new flipbook collection by importing a PDF from a public URL. Two details matter here: the file is a PDF, and the connector fetches it from a public web address. His copy on the laptop has no such address yet, so he first posts the report on the charity's website. He then gives Claude that URL and asks for a new collection. The connector's tools include `collection_create`.

He needs admin access to a Flipsnack workspace on a paid plan for the connector to be available to him.